Does a customer leave a chat with Claude feeling the same, better or worse than on arrival? Sentiment analysis tools can answer by scoring the start and the finish of each support conversation. Anthropic suggests that 90 percent of interactions with a Claude support chatbot should show sentiment that was either kept level or improved. This way of gauging the business effect of Claude in support is called sentiment maintenance.